**Signing in to a protected MCP server from a terminal**

Connecting to an HTTP or SSE MCP server that demands authorization needs no separate login command in the terminal Inspector. A browser opens at the authorization URL as part of the connection attempt, because the OAuth flow is launched for you. After the browser is redirected back to the local loopback listener, the pending connection finishes without further input, so you don't reconnect by hand. The single action that sets all of this off in the MCP Inspector TUI is selecting the server and pressing `c` once.